`total` is the field of `task_budget` that sets the size of a task budget, the Claude API's beta advisory token allowance (header `task-budgets-2026-03-13`). It gives the number of tokens Claude can spend across the agentic loop as one shared figure for thinking, tool calls, tool results, and output. Beside it, `type` is always `"tokens"`. Both go inside `output_config`:

```python
output_config={
    "task_budget": {"type": "tokens", "total": 100000},
}
```